NRI evaluates AI models continuously and from a business perspective, covering different industries and business types. According to the description of its session at Code w/ Claude 2026, these evaluations go beyond standard large language model (LLM) benchmarks. The stated aim is for NRI to give its clients the right model for each release.